**`max_content_tokens` in an agent definition**

`max_content_tokens` is a `web_fetch` setting in Claude Managed Agents (beta header `managed-agents-2026-04-01`) that puts a ceiling on the fetched page content added to the agent's context. Only positive integers are valid, and the setting does not apply to `web_search`. This Python SDK call creates an agent with a cap of 50,000:

```python
agent = client.beta.agents.create(
    name="Research Agent",
    model="claude-opus-5-6",
    tools=[
        {
            "type": "agent_toolset_20260401",
            "configs": [{"name": "web_fetch", "max_content_tokens": 50_000}],
        }
    ],
)
```

Java and PHP spell the field `maxContentTokens`; C# and Go spell it `MaxContentTokens`.